**Writing a provisioning script for MCP tunnels. Setup exits cleanly, and then what call invalidates the Workload Identity Federation token it used?**

None is needed, so your script can move on to the next step. With programmatic access, the setup component for MCP tunnels on Claude Platform (research preview) authenticates through Workload Identity Federation to fetch the tunnel token, generate a CA and server certificate, and register the CA with Anthropic. The federation tokens involved are short-lived, lasting 1 hour by default, and they expire automatically. After `docker compose run --rm setup` completes, there is nothing to revoke.

What remains is reading the tunnel domain from `data/tunnel-domain`, writing `config/mcp-proxy.yaml`, exporting `TUNNEL_TOKEN`, and starting the deployment.